## Code review: Claude Code setup script for laptops behind a TLS-inspecting proxy

The submitted script targets macOS and Linux machines on a network whose corporate proxy performs TLS inspection:

```bash
export CURL_CA_BUNDLE=/path/to/corporate-ca.pem
curl -fsSL https://claude.ai/install.sh | bash
```

**Comment 1: the diagnosis is right.** The errors you reported, `unable to verify the first certificate` and `SELF_SIGNED_CERT_IN_CHAIN`, are ones that an inspecting proxy can cause, as is `unable to get local issuer certificate`. Making the install download trust the proxy's CA (certificate authority) is the correct fix.

**Comment 2: a variable is missing.** `CURL_CA_BUNDLE` is for the install script's `curl` downloads. The script then runs `claude install`, and `NODE_EXTRA_CA_CERTS` is the setting for that command. Point both at a PEM file that holds the proxy's root CA certificate, which IT can supply, and run the installer in the same terminal:

```bash
export CURL_CA_BUNDLE=/path/to/corporate-ca.pem
export NODE_EXTRA_CA_CERTS=/path/to/corporate-ca.pem
curl -fsSL https://claude.ai/install.sh | bash
```

**Comment 3: add a note about the fallback.** If the install still fails with one of those certificate errors, ask IT for a file containing the public root certificates together with the proxy's full CA chain. Set both variables to that file.

**Comment 4: cover the time after installation.** Claude Code's own API requests need to trust the same bundle. The onboarding notes should tell users to set this for the installed Claude Code:

```bash
export NODE_EXTRA_CA_CERTS=/path/to/corporate-ca.pem
```

Colleagues on Windows PowerShell use `$env:NODE_EXTRA_CA_CERTS = 'C:\path\to\corporate-ca.pem'` for the same purpose.